**First week on a team that uses Claude Models on Google Cloud (Anthropic managed). I was given a project and a workspace ID. Where do they go for the `ant` CLI?**

Put them in two environment variables:

```sh
export ANTHROPIC_GOOGLE_CLOUD_PROJECT="<project>"
export ANTHROPIC_GOOGLE_CLOUD_WORKSPACE_ID="<workspace id>"
```

The flags `--google-cloud-project` and `--google-cloud-workspace-id` are the command-line alternative. Skip `ant auth login`, the browser sign-in, since it doesn't apply to Claude Models on Google Cloud (Anthropic managed). Other credentials can outrank these settings. In the CLI's first-match order, `ANTHROPIC_API_KEY`, `ANTHROPIC_AUTH_TOKEN`, a profile named by `--profile` or `ANTHROPIC_PROFILE`, and Workload Identity Federation variables all come earlier. `ant auth status` shows which credential source won.